A claim that a reachability gate leaves default behavior unchanged cannot be checked without the gate patch and the regression suite, so the validating agent is handed both, or all gate patches when the claim covers all gates. The suite, `regression.patch`, must be complete before that hand-over, and the report describes any later change to it. What the validator never sees, for gates or for proven candidates, is Claude's trace, notes or reasoning. It is given the claim and its coordinates. This validator is the clean agent of Stage 1, Default Attack Surface Reduction, in the Claude Security plugin's attack-surface-analysis skill.